An unexpected warning stops the developer of a library-book reservation kiosk just before her first test chat. She has picked where the session will run, and the Claude Console says that choice blocks the kind of tool server she attached.

She is testing an MCP tunnel, the Claude Platform feature (in research preview) that connects Claude to a private MCP server. Such a session starts on the Console's Sessions page, `platform.claude.com/sessions`, with a click on **Create session**. After choosing an agent and attaching the tunnel under **MCP servers**, she must select an environment, and only then click **Create session** a final time.

Environment selection is the point at which the Console can warn that the environment blocks MCP servers. When that warning appears, the guidance titled "Use the tunnel in an agent" covers it. Without a warning, she creates the session and asks her question.